**Decision guide: choosing a document source in the Claude Java SDK**

Every document sent to the Claude API from Java starts with `DocumentBlockParam.builder()`. The choice to make is where the content comes from.

If your program holds the PDF as a base64-encoded string, use a `Base64PdfSource`:

```java
DocumentBlockParam doc = DocumentBlockParam.builder()
    .source(Base64PdfSource.builder().data(base64String).build())
    .build();
```

If the PDF is available at a URL, swap in a `UrlPdfSource`. This example also gives the document a title, which is an optional field:

```java
DocumentBlockParam doc = DocumentBlockParam.builder()
    .source(UrlPdfSource.builder().url("https://...").build())
    .title("My Document")
    .build();
```

If the document is held in the Files API and you have its id, refer to it with the `.fileSource(...)` shortcut:

```java
DocumentBlockParam doc = DocumentBlockParam.builder().fileSource(id).build();
```

Whichever origin you pick, delivery is identical. Wrap the block with `ContentBlockParam.ofDocument(...)`, add your instruction with `ContentBlockParam.ofText(...)`, and hand the list to the request builder:

```java
.addUserMessageOfContentBlockParams(List.of(
    ContentBlockParam.ofDocument(doc),
    ContentBlockParam.ofText(TextBlockParam.builder().text("Summarize this").build())))
```

One naming point matters when code uses `client.beta().messages()`, which has its own `MessageCreateParams` in `com.anthropic.models.beta.messages`. The beta builder keeps the method name `.addUserMessageOfContentBlockParams(...)`; `addUserMessageOfBetaContentBlockParams` is the wrong name. What changes is the item type: the beta method takes `BetaContentBlockParam` values, for example `BetaContentBlockParam.ofImage(BetaImageBlockParam.builder()...build())`.